A nursing program director has one hour on the agenda of a department retreat to discuss AI. Earlier meetings drifted between anxious anecdotes and tool recommendations, so she needs a few questions to keep the group focused.

She can take them from "AI's impact and your discipline", a lesson in Claude Academy's course on teaching AI Fluency. The lesson's video explores three key questions for educators:

1. What gets automated in your field?
2. Where does human-AI partnership add the most value?
3. How do we prepare students to manage and remain accountable for AI systems in their future careers?

The director could give each question twenty minutes and ask her faculty to answer for nursing in particular. The lesson lists understanding these three things (automation, partnership, and accountability) among its key takeaways and calls that understanding crucial.